**Does `strict: true` on a tool change what the Claude API retains?**

*I only use strict tools, never structured outputs as such, so I figure the schema caching doesn't concern me?*

It does concern you. Strict tool use (`strict: true` on tools) goes through the same grammar pipeline as structured outputs, so the same rules apply. On `/v1/messages`, your prompts and Claude's outputs are not stored; only the JSON schema is cached, for up to 24 hours since it was last used.

Both are HIPAA eligible and rated "Yes (qualified)" for zero data retention (Legacy ZDR and the beta Enterprise Frontier Safeguards ZDR), meaning a bounded artifact is briefly retained. Protected health information (PHI) must not appear in JSON schema definitions. Under EFS ZDR, a customer-managed key turns structured outputs off with Claude Fable and Claude Mythos models.